**Matching an ELA lesson to the teacher's state standards**

A lesson plan in English language arts can follow the teacher's own state framework without the teacher being asked, provided the conversation already contains a clue. Three kinds of clue count: a mention of a state's name, a state-specific code (TEKS, SOL, OAS and CA-CCSS are examples), or a statement such as "I teach in [state]." The detected state becomes the jurisdiction for the Knowledge Graph standard lookup, and the default framework switches accordingly. This step, performed ahead of any clarifying question, is called State detection in `references/ela.md` of the Claude for Teachers skill `k12-lesson-plan-creation`.